Same-name tool definition changes and connectors that re-list their tools both alter the `tools` set, which a thinking block's signature records on Claude API models with preserved thinking (Claude Fable 5.1 and Claude Haiku 5.5 among them). Without the `inline-tools-2026-09-15` beta, neither has a natural append-only form, meaning a version that leaves everything already sent untouched. A workaround called rename-and-withdraw does exist, but it is rarely worth the effort. Check that the beta is available on your platform before planning around it.